Sofia tries to hook up her media company's proxy for Claude, and the console's test fails. Her code allows three listed channels and raises a 500 error for anyone else.

When you connect a Claude Tag gateway, the service you run between Claude and your internal systems, the connection check sends two requests to its path-less root route. One token is valid in audience, issuer, signature and expiry, but its subject isn't your organization; the answer must be 401 or 403. The other is for the **Control subject**, a reserved test identity in your organization used only for this check; the answer must be 2xx. Any other status fails.

Sofia must replace the 500 and add the control subject to her list. A prefix or `tenant` check would accept it unaided. In both designs, map it to no service.